A rotation runbook for a key that protects Claude data can be short. Rotate the material within the same key in your key management service (KMS), on your own schedule, and don't disable the earlier versions of that key. The runbook needs no entry for Claude, where no action is required. That is how key rotation works with customer-managed encryption keys (CMEK), the feature in which Claude keeps a record pointing to a key in your KMS.